After covering results, wins, misses and recommendations, a marketing report needs to say what comes next: which three priorities lead the coming period, which experiments or tests should be run, and what targets the key metrics should reach. In reports built with `/performance-report`, from the marketing plugin in Anthropic's knowledge-work-plugins repository, those forward-looking items make up the closing eighth section, called "Next Period Focus".